Among the examples in the ppt-template-creator skill's SKILL.md template (financial-analysis plugin, Anthropic's anthropics/financial-services repository) is a cover slide. It adds a slide from the cover layout with python-pptx, then fills the title and subtitle placeholders by comparing each shape's `placeholder_format.idx`. `[COVER_IDX]`, `[TITLE_IDX]` and `[SUBTITLE_IDX]` are bracketed values, replaced with numbers taken from analyzing the user's PowerPoint template.

```python
slide = prs.slides.add_slide(prs.slide_layouts[[COVER_IDX]])
for shape in slide.shapes:
    if hasattr(shape, 'placeholder_format'):
        idx = shape.placeholder_format.idx
        if idx == [TITLE_IDX]:
            shape.text = "Company Name"
        elif idx == [SUBTITLE_IDX]:
            shape.text = "Presentation Title | Date"
```